Mei is the platform administrator who reviews agent configurations for an online retailer. One team submitted a plan with two stronger models on call for the same agent, one for pricing questions and one for security questions. Another team wants to name its helper agent `anthropic.advisor` because it sounds official.

Both plans break rules of Claude Managed Agents (beta header `managed-agents-2026-04-01`). An advisor is a more capable model that the working model consults mid-turn, declared as `{"type": "advisor", "model": ...}` in the roster, `multiagent.agents`. A roster may contain at most one advisor entry, so the first team has to pick a single model. The advisor entry also occupies the name `anthropic.advisor` in the roster, which means no specialist agent there can use that name, and the second team needs another. The server enforces these rules at save time, so the teams meet them when saving the agent, not during a session.